Client code for Claude Managed Agents live previews can rely on ordering when a turn proceeds normally. The session reports `session.status_running`, and model inference begins with `span.model_request_start`. The preview then plays out as an `event_start` followed by its `event_delta` events. The complete text comes next in the buffered `agent.message`, before the end of inference is marked by the last event in the sequence, `span.model_request_end`.